**Four misconceptions about eval audits**

Teams that build on the Claude API audit their evals, the graded test sets used to compare models, prompts and configurations, before trusting the scores. Four beliefs get in the way.

**"A thorough report lists everything."** A report exists to support the decision that its reader is making. Only a handful of findings bear on that decision, and they disappear inside a catalogue of every departure from an ideal eval.

**"An audit that finds nothing has failed."** Finding nothing wrong is a legitimate outcome, and the report can say so. Concerns manufactured to fill the page have no place in it.

**"All findings carry similar weight."** There are two severity levels, and the dividing line is what happens to the conclusion. Defects likely to make the numbers actively misleading come first. Counting infrastructure errors as failures is one such defect, and treating "no answer" as "negative" is another. Issues that add noise or limit how far the results generalize, while leaving the conclusion standing, come second.

**"The auditor knows better than the author."** A choice that looks wrong from outside may follow from a deadline, a constraint or an intentional trade-off, and the person who built the eval almost always has context that the auditor lacks. Wording such as "one thing that can cause trouble here is..." suits a finding better than "this is wrong." Each finding says what was observed, why it might matter and one concrete change, and the author makes the call.